It's Wednesday, and Priya, a freelance grant writer, has burned through her whole week's allowance in Claude on two large applications. A third is due Friday. Waiting a few hours won't help, because the longer cap is the one blocking her.

The tool for this is a weekly reset, provided her account has been offered one. Claude limit resets are handed out occasionally to eligible plans and come in several types; the weekly type returns the weekly usage limit to full right away. Priya should confirm the offer says "weekly" rather than "five-hour," since a five-hour reset refills the session limit instead. To redeem it, she goes to Settings > Usage, clicks "Reset for free" in the Limit resets section, and confirms. Her weekly limits will still reset on their normal day and time afterward.